**Q: How do I make Claude on Amazon Bedrock quit writing the moment a certain string shows up? And will I have to trim that string off the end afterward?**

Use stop sequences, and no trimming of that string is needed. Stop sequences are a list of strings that force Claude to end its response immediately. As soon as Claude generates any string in the list, it stops and returns whatever it has generated so far. The stop sequence itself is not included in the response, so your marker does not appear at the end of the text. If you ask Claude to "Count from 1 to 10" with "5" as the stop sequence, the reply is "1, 2, 3, 4," and the 5 is left out.